The `expression` parameter of the `calculator` tool in the Claude Cookbook "Tool evaluation" notebook (September 10, 2025, model set to `claude-sonnet-4-6`) takes Python syntax, but its description is empty. In the sample report the agent first wrote exponentiation with `^` on the compound interest task and received an error. It then switched to Python's `**` operator:

```python
10000 * (1 + 0.05/12)**(12*3)
```

That call returned 11614.722313334678. The agent's feedback asked that the parameter specify Python syntax, in particular `**` in place of `^`.